On Claude Platform on AWS, Sanjay tries to attach his team's AWS KMS key to a project, and the request comes back with an error. He searches for a special test value to add to the key policy and finds none.

The error comes from how customer-managed encryption keys (CMEK) are attached on that platform. When a key is set through a Workspace's `external_key_id`, it is validated against that Workspace at that moment, so a key-policy problem is reported as an error on the same request.

Claude Platform on AWS has no separate validation value. The organization's own key is validated against the Workspace's own `compartment_id`, the identifier of its encryption compartment, which appears in the Workspace object. Sanjay's key policy uses the compartment condition, so he adds the Workspace's `compartment_id` to that condition before attaching the key and then sends the request again.